Something has to turn a due timer into work, since timers in an always-on agent do not initiate runs themselves. The job involves scanning the timer store at a fixed interval, marking due follow-ups (the agent's self-set deadlines) as done, and advancing due schedules (recurring tasks) to their next occurrence. It ends with adding an event to the event inbox and waking the worker that starts the run. Developers can build their own service for this or use a durable execution engine. Anthropic's "Building always-on agents" names the component, typically a background service, the scheduler.